Every scenario on a product owner's checklist passes in the ported app, yet he suspects users will hit small annoyances that nobody thought to list. Mike Krieger, co-lead of Anthropic Labs, went a step past his own list during a Python-to-TypeScript migration with Claude Code. After his 7 real-world scenarios passed against both codebases, Claude designed its own end-to-end test suite and ran it autonomously overnight, fixing what broke and re-running four nights in a row. According to Anthropic's July 16, 2026 account, this "caught the paper cuts no scenario list would have predicted," paper cuts being small problems. The project was one of the Anthropic migrations that used Claude Fable 5, Claude Opus 4.8 and dynamic workflows.